`trace.setGlobalTracerProvider(provider)` registers an OpenTelemetry tracer provider for the whole process; `trace` is imported from `@opentelemetry/api`. The Anthropic TypeScript SDK picks up that global provider, so a client built with a plain `new Anthropic()` produces spans for calls such as `client.messages.create`. Registration has to happen before the first SDK call that should be traced.

```typescript
import Anthropic from "@anthropic-ai/sdk";
import { trace } from "@opentelemetry/api";

trace.setGlobalTracerProvider(provider); // provider: an OpenTelemetry tracer provider

const client = new Anthropic();
const message = await client.messages.create({
  model: "claude-opus-5-6",
  max_tokens: 1024,
  messages: [{ role: "user", content: "Hello, Claude" }],
});
```